**"Adversarial verification" versus "completeness critic": same idea with two names?**

They are separate patterns, both named in the `Workflow` tool description of Anthropic's Python orchestration mode example for the Claude API, and they target different problems.

Adversarial verification uses a second wave of agents. That wave takes the findings the first wave produced and checks them against the material being examined, so it tests claims that were already made. A completeness critic is one agent, and its job is to hunt for what the others missed.

Consider an audit of a billing service. Verification agents would reread the code to confirm that each reported bug is real, while the critic would look for bugs nobody reported.